**Does an interrupt cancel the job my code started for a call?**

*I interrupted the agent, and a call I was still processing now shows an error result. I took that to mean the platform killed my background job too. Correct?*

No, stopping that job is up to you. In a Claude Managed Agents (beta) session with async tools, the server can close a call, for example at an interrupt, and the call then has an error result that you never sent. If the work behind the call must not continue, stop it in your own code.

Closure isn't the only source of such results. A denied call gets an error result too, and so does a built-in or MCP call that fails.